**`state/ledger.jsonl`**

`state/ledger.jsonl` is the ledger of the `agentpolicy` tool in the openshell-policy reference (anthropics/claude-quickstarts), and its README describes it as "state, not a log." The tool reads from it the stops, the circuit breaker's counts, the proposals already decided and the sandboxes that agentpolicy made. Rotating, truncating or moving the file is never safe. Any stop in the missing part ceases to be in force, and each sandbox whose record disappeared is replaced at its next work item, along with its `/workspace`. The file should be backed up and copies of it shipped; `agentpolicy status` prints which file is in use.